`--profile` and `ANTHROPIC_PROFILE` let a user of `ant`, the Claude API's command-line tool, switch between named profiles, which is how privileged and routine work stay apart. A profile's OAuth scope set rides on every token that profile mints. For that reason, privileged tasks belong on their own profile, say `admin`, and daily inference runs on the unprivileged one, say `default`.

```sh
ant --profile default models list
ANTHROPIC_PROFILE=default ant models list
```